**How does RAINN's team access Claude Code, and what's their workflow for a new integration?**

RAINN, the Rape, Abuse & Incest National Network, runs on AWS and uses Claude Code through Amazon Bedrock. CTO William Bondurant put it this way in Anthropic's customer Q&A: "We're an AWS shop, so we go through Amazon Bedrock." For the workflow, he said his engineers can spin up a "council of agents" to write the code for an integration such as Signal, with Telegram named as the next one. The engineers work from a clear spec, and they review everything before it ships.